Ending access to a shared artifact does not pull back copies that coworkers have already made. Anyone in your organization who can open a Claude artifact can usually duplicate it, and the copy they create holds whatever saved entries were visible to them at that time. Those copies stay with their makers even after the owner of the original Claude artifact turns sharing off.